**Q: We want to control which Claude Desktop version our people run on our 3P deployment. How do we stop it updating itself, and what's the catch?**

Set the managed-configuration key `disableAutoUpdates` to `true`. By default it is `false`, and Claude Desktop on third-party (3P) checks Anthropic's update feed and downloads new builds. With `true`, the app never checks for or downloads updates, so your IT team must redistribute new builds itself.

Two side points matter. Automatic plugin updates in local Code sessions stop as well, unless a user sets Claude Code's `FORCE_AUTOUPDATE_PLUGINS` variable. And on Linux the key doesn't stop `apt` updates: the standard `claude-desktop` package adds Anthropic's apt repository, which you turn off on the device.